A contract developer has inherited a Salesforce project from a charity. She has to write a nightly job that processes donation records, add tests for it, and judge whether the code left by her predecessor is any good.

The sf-apex skill covers this kind of work. It is part of Cirra AI Salesforce Admin, a plugin listed in the Claude marketplace. According to the listing, sf-apex generates and reviews Salesforce Apex code "with 2026 best practices and 150-point scoring", and it does so using the Cirra AI MCP Server.

The listing says to use the skill when writing Apex classes, triggers, test classes or batch jobs, and also when reviewing. Her nightly process matches the batch job case, her tests match the test class case, and the inherited code is material for a review with the 150-point scoring.